**Filling the cache before a user arrives**

To spare the first user from waiting on an uncached prompt, an application can send the Claude API a request that generates no output and only writes the shared prefix to cache. It sets `max_tokens` to 0, carries an explicit `cache_control` breakpoint on the prefix's last block, and copies the upcoming traffic's model, thinking configuration, and effort. It goes out at startup or on a timer within the cache's lifetime. Streaming isn't possible at zero tokens, which is why the Claude Cookbook's November 2, 2026 Python example called `messages.create`. The technique is called pre-warming.

```python
request = settings | {  # settings: same model, thinking, effort
    "system": [{"type": "text", "text": prompt, "cache_control": {"type": "ephemeral"}}],
    "messages": [{"role": "user", "content": "warmup"}],
    "max_tokens": 0,
}
client.messages.create(**request)
```